Before next quarter's budget meeting, a travel company's media director has to explain which channels deserve credit for bookings and whether extra spending would bring extra sales. The company's data is held in Eulerian.

The attribution features of the Eulerian Marketing Platform MCP address these questions. The integration links Claude to a Eulerian Technologies account, and its Claude marketplace listing says it gives access to multi-touch attribution models, marketing mix modeling (MMM) with saturation curves, incrementality testing, view-augmented attribution and full customer journey analysis. He can ask Claude about any of these in plain English. The access also extends to settings: through the same connection, Claude can manage media categories and real-time attribution model configurations.